# Reading the plan warning about cleared Claude Tag settings

**Symptom.** While adding a Claude Tag channel or workspace (beta, Claude Enterprise organizations only) to the Anthropic Terraform provider, the plan warns that the apply clears settings. It does not say which values are currently stored.

**Cause.** This is first-apply behavior. A workspace resource always clears the settings left out of `settings` on its first apply, and a channel resource does so if the channel is already set up. The affected settings are `enabled`, `instructions`, `model`, `environment_id` and `guest_policy`.

**Fix.** Hold off on the apply and import the channel or workspace, which lets you see the stored values and keep them. Then review these items:

1. *`guest_policy`.* A stored `restrict` that gets cleared can leave Claude answering with a Slack guest present in the channel. Its Terraform form differs from the API object, so check the Terraform Registry before declaring it.
2. *`enabled`.* Clearing a stored `false` turns Claude on, except where the inherited value is `false`. Clearing a stored `true` turns Claude off where the inherited value is `false`. If no settings level sets it, Claude is on. Declare `enabled = false` when Claude must stay off.
3. *`reply_mode`.* A channel's reply mode is outside the warning's scope: left out, it keeps its value.

**Related check.** The data sources for one channel or one workspace offer two views. Without extra arguments they read stored settings, the ones at risk of being cleared. Adding this line switches them to the settings that apply after inheritance:

```hcl
include_inherited = true
```